**Manual invalidator search with logged payloads**

The manual search for a prompt-cache invalidator on the Claude API has three steps. Record the complete JSON body of several consecutive requests, remove every `cache_control` marker (the field that sets a cache breakpoint), and diff each request against the next. Ignore the newly appended turn. The earliest difference remaining in the overlap is the invalidation point. A Python helper for the stripping step:

```python
def strip_markers(node):
    if isinstance(node, dict):
        return {k: strip_markers(v) for k, v in node.items() if k != "cache_control"}
    if isinstance(node, list):
        return [strip_markers(v) for v in node]
    return node
```